**Mapping a citation back to the right retrieved document**

*My tool returned one search result, so I expected index 0. Claude's citation has `search_result_index: 1`. Where does the extra one come from?*

Most likely an earlier message in your request already contains a `search_result` block. In the Claude Messages API, `search_result_index` is a 0-based position among all `search_result` blocks in the request, in the order they appear. It makes no difference whether a block arrived as top-level user message content or inside a tool result, since both share one count.

For example, a pre-fetched product overview in the first user message is `search_result_index: 0`. A pricing page that a knowledge base tool returns afterward is `search_result_index: 1`. To resolve an index, walk through all messages and tool results in order and collect the search results into a single list.